`AsyncAnthropicGoogleCloud` is the async version of the `AnthropicGoogleCloud` client in the Anthropic Python SDK. Its constructor takes the same `project`, `location` and `workspace_id` arguments. A single request is awaited, while a streamed one uses `async with` to open the stream and `async for` to read `stream.text_stream`:

```python
from anthropic import AsyncAnthropicGoogleCloud

client = AsyncAnthropicGoogleCloud(
    project="your-gcp-project", location="us-central1", workspace_id="wrkspc_..."
)

message = await client.messages.create(
    model="claude-haiku-5-5",
    max_tokens=1024,
    messages=[{"role": "user", "content": "Hello!"}],
)

async with client.messages.stream(
    model="claude-haiku-5-5",
    max_tokens=1024,
    messages=[{"role": "user", "content": "Hello!"}],
) as stream:
    async for text in stream.text_stream:
        print(text, end="", flush=True)
```